Even when trial data are coded or unlinked, extra details like diagnosis, sex, ethnicity or age might make a particular person or family identifiable, and a protocol can discuss whether that is so. It can also state up front whether data and samples carry identifiers or are coded or unlinked. Both are suggested inclusions under Confidentiality and Privacy in FDA-Clinical-Protocol-Template.md, an asset of the clinical-trial-protocol skill in the anthropics/healthcare GitHub repository.